To see which headers come back from the Claude API, an engineer on a plant-care reminder app has been replaying requests by hand outside the Go program. The typed message that the program receives holds Claude's reply, but the engineer wants the HTTP details of that same call.

The Anthropic Go SDK exposes the raw response through the request option `option.WithResponseInto()`. It takes the address of an `*http.Response` variable:

```go
var response *http.Response
message, err := client.Messages.New(ctx, params,
	option.WithResponseInto(&response),
)
if err != nil {
	panic(err)
}
fmt.Printf("%+v\n", message.Content)
fmt.Printf("Status Code: %d\n", response.StatusCode)
fmt.Printf("Headers: %+#v\n", response.Header)
```

`params` is an `anthropic.MessageNewParams`. One call yields the parsed content, the status code and the headers, so the manual replays can stop.